**File transfers with connectors (beta) in Claude**

File transfers is a beta setting for connectors, which link Claude to outside apps and services. On Claude Team and Enterprise plans it is off until an Owner or Primary Owner turns it on. The setting holds two separate switches: "File uploads to connectors" and "File downloads from connectors." The Owner can turn on either one alone or both together.